Tomás coaches runners and is making a three-part talking video. He would like the middle part to feel closer to his presenter's face, but he does not want to spend credits on edited images.

The QuickDesign skill's UGC video pipeline has a transition style for this, called framing-progression. Every segment uses the same source image, and the middle segment's prompt gets an explicit line: "Medium close-up framing". The result is a zoom-in and zoom-out feel across the cuts, with no image edits.

The style is opt-in only. The pipeline's default is plain talking-head UGC with a single reference, so Tomás has to ask for the effect. The closer look comes from that framing line and not from movement instructions, because the pipeline bars camera-motion verbs such as "slowly zooms in" from every prompt.